**Q: Who wrote the Anthropic article about finding your "unknowns" when coding with Claude Fable, and when did it come out?**

A: "A field guide to Claude Fable 5: Finding your unknowns" was written by Thariq Shihipar, a member of technical staff at Anthropic. It is dated July 6, 2026, and appears on claude.com under the Claude Code product. Shihipar uses "unknowns" for the gap between what he gives Claude (prompts, skills and context) and the place where the work has to happen, such as the codebase and its actual constraints. The article describes, in the first person, the patterns he uses to uncover those gaps before, during and after implementation.